The Benevity connector in Claude carries no extra charge. It is free on all paid Claude plans, meaning Pro, Max, Ultra, Team, and Enterprise. A separate Benevity account is not needed either. Users on those plans can have Claude search Benevity's database of verified nonprofit organizations and read their profiles without paying an additional fee for the integration.